**How a GitHub Actions run authenticates to the Claude API with Workload Identity Federation**

Workload Identity Federation (WIF) gives a GitHub Actions workflow access to the Claude API through short-lived credentials. Two tokens are involved. The first is an identity token signed by GitHub's hosted issuer, `https://token.actions.githubusercontent.com`, which every workflow run is able to request. The workflow trades it for the second, a short-lived Anthropic access token, and the CI jobs use that access token for their Claude API calls.

The identity token is a JSON Web Token (JWT) whose claims describe the run that asked for it. Decoded, one looks like this:

```json
{
  "iss": "https://token.actions.githubusercontent.com",
  "sub": "repo:your-org/your-repo:ref:refs/heads/main",
  "aud": "https://api.anthropic.com",
  "repository": "your-org/your-repo",
  "repository_owner": "your-org",
  "ref": "refs/heads/main",
  "sha": "abc123...",
  "workflow": "CI",
  "actor": "octocat",
  "event_name": "push"
}
```

Here `iss` names GitHub's issuer, and `aud` holds the audience that the workflow chose when it requested the token.

The subject claim, `sub`, combines the repository with the context that triggered the run. Its form depends on the trigger:

| Trigger | Form of `sub` |
|---|---|
| Push to a branch | `repo:<owner>/<repo>:ref:refs/heads/<branch>` |
| Pull request | `repo:<owner>/<repo>:pull_request` |
| Environment-gated deployment | `repo:<owner>/<repo>:environment:<name>` |

The token above therefore came from a push to `main` in `your-org/your-repo`.

On the Anthropic side, a resource called a federation rule decides which runs are allowed to authenticate. It does so by comparing the token's claims with its own match conditions. The `sub` claim is one of the values it checks, and it can also check others, for example `repository_owner` and `ref`.